**Q: I can't get a chat controller at startup in my Zoom Windows Meeting SDK app. I suspect it only works after the app has joined a meeting. Is that correct?**

That is correct. The chat controller, `IMeetingChatController`, is unavailable unless the app is in a meeting, meaning its status is `MEETING_STATUS_INMEETING`. The Windows chat example in the partner-built Zoom plugin, in Anthropic's knowledge-work-plugins repository, names this as a common pitfall. Its integration sample waits for that status in the meeting status callback:

```cpp
void MeetingServiceEventListener::onMeetingStatusChanged(
    MeetingStatus status,
    int iResult
) {
    if (status == MEETING_STATUS_INMEETING) {
        onInMeeting(g_meetingService);
    }
}
```

In that sample, `onInMeeting` is the app's own function. It initializes chat, which includes calling `GetMeetingChatController()` on the meeting service, and then sends a greeting to everyone.